Optimization Function Selection, a skill file in the bio-research plugin of Anthropic's knowledge-work-plugins repository, uses the Foldscope as its example of an invention and evaluates it with a custom metric. The two axes are "good" and "people." The Foldscope receives MEDIUM on "good," since it provides functional microscopy, and VERY HIGH on "people," since it reaches millions of students globally.